A production analyst needs three things from the Claude for Manufacturing plugin this week: a ranking to read at a glance, raw records to pivot, and a customer quote. She asks whether all three will arrive as web pages.

The plugin's artifact style guide names three kinds of output, and only one of them is an artifact. A report, dashboard or ranked analysis becomes an HTML artifact in the plugin's house style, because it is read at a glance and referred back to. A dataset becomes an XLSX workbook with a tab per entity, because it is meant to be filtered, pivoted and checked. A controlled document goes in the plant's own template, because it has a plant-specific or customer-specific shape. So her ranking is a page, her records are a workbook, and her quote uses the plant's template.